Before a trade fair, event coordinator Luis wants a script that attaches an existing label to one meeting room, attaches it to the rooms at one site, and takes it off a room afterward. His developer has only the permission for editing labels.

That scope, `zoom_rooms:update:tag:admin`, is listed for "Edit Tag". Attaching and detaching use a different resource, `room_tag`. The Zoom plugin's granular OAuth scopes reference (Anthropic's `knowledge-work-plugins` repository), which matches Zoom API endpoints to permission strings, lists these for Zoom Rooms tags:

```
zoom_rooms:update:room_tag:admin   Assign Tags to a Zoom Room
zoom_rooms:update:room_tag:admin   Assign Tags to Zoom Rooms By Location ID
zoom_rooms:delete:room_tag:admin   Un-assign Tags from a Zoom Room
```

One update scope covers both ways of assigning, whether to a single Zoom Room or by location ID. Un-assigning has its own delete scope. The script for Luis needs both `room_tag` scopes.